**Authenticating the bootstrap fetch without a per-user sign-in**

Credentials for a Claude Desktop bootstrap server (the HTTPS endpoint that returns configuration) shouldn't be written into the URL as `user:pass@`. Supply them as HTTP request headers, which accompany each bootstrap config fetch and whose values are masked in both diagnostics and telemetry. As long as no OpenID Connect provider is configured in `bootstrapOidc`, the app accepts those headers as enough and asks nobody to sign in for the fetch. The name-to-value object is `bootstrapHeaders`, introduced in version 1.32885.1 and settable only through an MDM profile or the local configuration file.